A new program officer at an aid agency asks why complaints from communities can take so long to process when each one is only a few sentences. Prosper Global's experience before it used Claude shows where the time goes. In CARM, the humanitarian organization's Community Accountability Reporting Mechanism, someone had to transcribe each report, translate it, read it, decide which theme it fell under, grade its severity against the organization's guidance, and route it for action. The strain appeared in three places. Volume was one: teams had more feedback than they could process quickly. Language was another, since local dialects were hard to translate and respond to. The third was consistency, because two people could grade the same case differently. The cost was staff time and delay.